Reading the code that assembles each request tells a developer which input repeats exactly and which is new every time. Usage measurements tell the developer how much input went uncached. A prompt-caching estimate for the Claude API needs both, because per-request payload can never cache regardless of its volume. The measured side of the blend is `uncached_input_tokens`; treating that whole figure as cacheable would inflate the ceiling by the size of the unique payload.